**Agent Proxy (Claude Tag)**

Agent Proxy is the network layer in Claude Tag, the second generation of the Claude app in Slack, that injects credentials into Claude's outbound requests. The injection happens at the network boundary, outside the sandbox where the session runs. Agent Proxy attaches a credential when the outgoing request matches the rules that an admin set.